**How do I get an MCP tunnel token by hand?**

An install that skips programmatic access has no setup component to fetch the tunnel token, so a person retrieves it from the Claude Console. This applies to the manual Docker Compose flow for MCP tunnels on Claude Platform, currently a research preview. Open the detail page of the tunnel and look for **Token**. Fetch the value first and copy it second: the copy icon handles the second action, and the first belongs to the eye icon shown beside **Token**.